An admin who no longer has the build output for an earlier plugin release can still turn those files into a new version in Claude Enterprise. This works when the plugin is organization-owned, lives in a `manual` marketplace, and the archive satisfies the current upload requirements. No edits to the zip are needed, since the Plugins API returns it just as stored. The file comes from the version's `/content` endpoint, `GET /v1/organizations/plugins/{plugin_id}/versions/{version}/content`.